Teams that use Claude Tag's on-call setup get a Bundle attached by that setup, and edits to it must be made in claude.ai. Automation such as a secret rotation pipeline can't modify it. It belongs to the set of Claude Tag Bundles that can't be changed by the Claude Tag API, a beta available to Claude Enterprise organizations only.